**Editor's Notes on an Outdated Claude API Tutorial**

The draft below was written across several model generations. Each note quotes a line and gives the correction.

*"Start with Sonnet 3.5, or Sonnet 3.7 if you prefer."* Both are retired, as is Sonnet 4. Point readers to `claude-sonnet-5-6`, the suggested successor for retired Sonnet models.

*"Sonnet 4.5 and Sonnet 4.6 are interchangeable choices."* Their status differs. Claude Sonnet 4.6 resolves directly to `claude-sonnet-4-6`. Claude Sonnet 4.5 is retired on Anthropic-operated platforms, where `claude-sonnet-5-6` is the suggested replacement, although Amazon Bedrock's `bedrock-runtime` still serves it.

*"The latest Sonnet is `claude-sonnet-5`."* That ID is Sonnet 5, one of three in its line alongside `claude-sonnet-5-5` (Sonnet 5.5) and `claude-sonnet-5-6` (Sonnet 5.6). "Latest sonnet", "newest sonnet", "cheapest sonnet" and "balanced" all mean the 5.6 ID.

*"For quick jobs, use Haiku 3 or Haiku 3.5."* These are retired too, and `claude-haiku-5-5` is their suggested successor. Claude Haiku 5.5 is also the model behind "haiku", "haiku 5.5", "fast", "cheap", "latest haiku" and "newest haiku".

*"The appendix benchmarks Haiku 4.5."* Keep `claude-haiku-4-5` there, since the text names that version specifically and the model is still served.

*"Heavier tasks can use Opus 4 or Opus 4.1."* Neither is available any longer. Substitute `claude-opus-5-6`, so that Opus, Sonnet and Haiku each have one suggested successor in the revised text.